Priya, a university teaching assistant, is writing a terminal chatbot in Kotlin that answers questions with help from outside tools. Her first version crashes whenever one question fails, and students must press Ctrl+C to leave.

The chat loop in the Kotlin client tutorial for the Model Context Protocol (MCP), the open standard through which a client reaches tools on a server, solves both problems. `chatLoop()` reads each line with `readlnOrNull()` and stops when input ends or when the line, trimmed and lowercased, equals `quit`. The call to `processQuery`, which sends the question to Claude and runs any tools, sits inside `try-catch`. An exception prints an error line, and the next prompt appears.

```kotlin
suspend fun chatLoop() {
    println("\nMCP Client Started!")
    println("Type your queries or 'quit' to exit.")

    while (true) {
        print("\nQuery: ")
        val message = readlnOrNull() ?: break
        if (message.trim().lowercase() == "quit") break

        try {
            val response = processQuery(message)
            println("\n$response")
        } catch (e: Exception) {
            println("\nError: ${e.message}")
        }
    }
}
```